Transcript is the label for the part of the Claude Console's session viewer that holds the conversation of a Claude Managed Agents (beta) session. Its content is grouped by model request. It includes the agent's thinking, tool calls together with their inputs and results, and message text as that text streams. You can filter the events shown there, and you can copy or download them in JSON form.